After producing a list of candidate targets, an academic researcher may want to see how it compares with existing data. Viewing prioritization analyses and association evidence for those targets is one way to make the comparison, and it is open to academics at any level. In Claude, the tool for this is the Open Targets connector, which draws on the Open Targets Platform.